**A conversation about wiring an approval button to Claude Managed Agents**

Two engineers are adapting Anthropic's Python reference tool loop (beta sessions API, Python 3.11 or later, `anthropic` 2.19.0 or later).

**Mara:** The user clicks Approve on a custom tool call. I put the ID in `custom_tool_use_id`?

**Jon:** That field belongs to the result event. An approval names the call in `tool_use_id`:

```python
{"type": "user.tool_confirmation", "tool_use_id": call.id, "result": "allow"}

{"type": "user.custom_tool_result", "custom_tool_use_id": call.id,
 "content": [{"type": "text", "text": "done"}], "is_error": False}
```

`call.id` is the tool-use event's own `id`, `result` may also be `"deny"`, and either event goes through `sessions.events.send(session.id, events=[event])`.

**Mara:** Do built-in and MCP tools need another handler?

**Jon:** No. Any call in state `ask` gets that same confirmation, be it `agent.tool_use`, `agent.mcp_tool_use` or `agent.custom_tool_use`. The loop executes only the last kind, and only in state `allow`.

**Mara:** So I start the tool once the send returns.

**Jon:** Wait for the confirmation to come back with `processed_at` set. Without it the event is merely queued, the server can still drop it, and the loop ignores it. Its ID isn't marked as seen either, so the processed copy is still handled. Other event types are acted on straight away even when unprocessed.

**Mara:** What if the server refuses my confirmation?

**Jon:** A 401 or 403 is raised. Any other 4xx apart from 408, 409 and 429 is printed as `Send refused, so dropping it` and abandoned, since a retry can't change the answer. An archived session is one example. Streaming, retrieving and listing are stricter and raise on every one of those statuses.

**Mara:** And overnight, with nobody at the button?

**Jon:** Answer `deny`. Never allow every paused call.